**Canonical Lifecycle (Zoom plugin, Contact Center)**

The Canonical Lifecycle is the seven-step sequence that the partner-built Zoom plugin, in Anthropic's knowledge-work-plugins repository, gives for a Zoom Contact Center integration:

1. Initialize context.
2. Determine active engagement context.
3. Build/init channel service/client.
4. Register callbacks before launching UI.
5. Start channel view.
6. Process status/context events.
7. End and cleanup.

Callback registration, at step four, comes ahead of starting the channel view at step five.